Whole working directory, one subdirectory, or a list of files: a developer may be asked to pick one of these before a Claude model migration touches any code. The choice comes up when the request leaves its scope open, for instance by giving the target model and nothing else. Whether the project uses the Messages API or Claude Managed Agents (beta) makes no difference to the question. The tool asking is the `claude-api` Agent Skill, running its `migrate` subcommand.